**What does Anthropic think actually changes for a security team once models like Claude Mythos are routine?**

In an October 6, 2026 article about Comcast and Booz Allen, Anthropic said that as models with the capabilities of Claude Mythos become part of everyday security work, organizations can examine their own systems the way a skilled attacker would. In practice that means tracing how code, configuration, and legacy components interact, then closing the gaps between them before anyone else finds a way through. The emphasis falls on interactions. Comcast, for example, used Claude Mythos Preview to find a critical authentication vulnerability that arose from multiple systems and assumptions that each appeared correct when reviewed independently.